In a museum's cataloguing tool, curators discuss a scanned painting with Claude Sonnet 5.5 over several days. The scan sits behind a signed link that expires long before they finish, and the developer fears that a new link will count as editing the history.

It does not. On Claude models with preserved thinking, altering an earlier message can invalidate later thinking and fail the prefix check with a 400 error. For a file sent by URL, however, the Claude API compares the bytes it fetched. A freshly signed URL that returns the same scan is fine.

The risk lies in the opposite case, an address whose content gets replaced. If a conservator could upload a retouched scan to the same location, a URL is unsafe. The tool should then send a `file_id` or base64 data from the first request.